**Q: Code review flagged that my cost-dashboard connector doesn't identify itself when it calls Anthropic. First time I've heard of this. What should it send?**

Your reviewer means the User-Agent header. Anthropic asks developers who build an integration on the Usage and Cost Analytics API (beta) to set one, because it helps Anthropic understand usage patterns. The suggested format is your app's name, its version and a URL:

```text
User-Agent: YourApp/1.0.0 (https://yourapp.com)
```

Replace those three placeholder values with your connector's own. The header goes alongside, and does not replace, the two that every request needs: `anthropic-beta: analytics-usage-cost-2026-08-24` and `anthropic-version`, which the SDK and the `ant` CLI send for you.